**Decision guide: recovering, copying or relocating a Claude Code session**

Four features that shipped the week of December 14–18, 2026 deal with where a session or its history has gone. The right one depends on what is missing and which application is open.

**Earlier messages are out of view, and you are in VS Code.** Choose Show older messages in Claude Code for VS Code. It is meant for a compacted session that you have reopened or for a session that has grown very long, and it brings the earlier messages back.

**A whole session has vanished from the list, and you are in Claude Desktop.** Open the page that lists all your Code sessions and use Find missing sessions. It recovers sessions on this computer that dropped off the list.

**A remote or Linux-subsystem session needs a different folder.** Claude Desktop can move an SSH session or a WSL (Windows Subsystem for Linux) session with Change folder… or with `/cd`. The move is available for sessions that have no worktree.

**The session is in Claude Code and you want it in Claude Desktop.** Type `/desktop`. The command was announced for people who sign in with an API key or a Console account. It copies the session, and nothing is copied until it has asked you.

Two of the four bring back something lost from view, either messages or a session. The other two change where the work sits, by moving it to a new folder or copying it to Claude Desktop.